**Migration guide: from direct Messages calls to a Message Batch**

Python code that calls the Messages API directly receives each answer immediately. The Message Batches API takes many such requests together and runs them asynchronously, which changes three habits.

**Waiting replaces returning.** Creating a batch gives you a batch object whose `processing_status` is `in_progress`. Results become ready when that field turns to `ended`, and it does so only after every request in the batch has finished. Keep the `id` from the create response, or obtain it later by listing batches, and poll with it:

```python
import time

import anthropic

client = anthropic.Anthropic()
MESSAGE_BATCH_ID = "msgbatch_01HkcTjaV5uDC8jWR4ZsDV8d"

while True:
    message_batch = client.messages.batches.retrieve(MESSAGE_BATCH_ID)
    if message_batch.processing_status == "ended":
        break
    time.sleep(60)
```

The loop asks the retrieval endpoint for the batch, leaves when processing has ended, and otherwise pauses for 60 seconds. A person can watch the same state in the Console at https://platform.claude.com/workspaces/default/messages/batches.

**Identifiers replace call order.** With a direct call, you know which prompt produced the response in hand. Batch results have no guaranteed order, so the answer to request two may be listed ahead of the answer to request one. Give each request a unique `custom_id` and always join results to inputs on that field.

**The creating request sets the version.** Batch results follow the API version of the request that created the batch. Write the code that consumes them for that version.